**Q: /release-context in FXMacroData is only a forward calendar, right? Nothing about data that's already out?**

That's mistaken. The `/release-context` slash command in the FXMacroData plugin for Claude reviews scheduled macro releases, and it also reviews recent publication or revision changes. A revision is a later change to a figure that was already published, so the command's scope includes data that has come out as well as the schedule. The Claude marketplace listing describes it as "Review scheduled macro releases and recent publication or revision changes". It is one of six slash commands in the plugin.